Kwame looks after computers for a university lab. He keeps a text file of long model identifiers and retypes them into settings, and he has already mistyped one.

Claude Desktop on third-party (3P) can spare him the typing in version 20.10192.0 or later, provided his provider and credential kind support model discovery, which finds the models the provider offers. In the in-app configuration window, he clicks **Test model discovery**. He then adds the models that the test found from the **Choose a model** menu under the model list. They become entries of `inferenceModels`, the key that lists the models in the picker.

Microsoft Foundry has no such test. If Kwame's lab used Foundry deployments with names of their own, he would have to enter those names himself.